Mei is building a connector between Claude.ai and her studio's project tracker. Her notes list a dropped connection that behaves oddly when it comes back, a tool that never shows up, and a question about login tokens. She needs to know whether one place handles all three.

The GitHub repository anthropics/claude-ai-mcp, the communication hub for Model Context Protocol (MCP) integration in Claude.ai, covers five areas:

- **Integrations**: connecting MCP servers to Claude.ai
- **Session management**: initialization, reconnection and lifecycle behavior
- **Protocol support**: SSE, Streamable HTTP and transport changes
- **Tool and resource handling**: how Claude.ai discovers and invokes MCP tools
- **OAuth and authentication**: token handling for MCP servers

Her dropped connection falls under session management, the missing tool under tool and resource handling, and the token question under OAuth and authentication. She can report the bugs through the repository's Issues.